**Q: Our law school clinic loses a lot of time on day-to-day case admin: dates, updates, letters. What does Claude for Legal's clinic plugin do about that?**

The `legal-clinic` plugin has one agent for each of those jobs. Clinic Deadline Tracker (`/legal-clinic:deadlines`) lets you add, report, update and close case deadlines, and its warnings are malpractice-aware. Case Status Summarizer (`/legal-clinic:status`) writes a case's status according to audience, in a client, professor or court-ready version. Client Letter Drafter (`/legal-clinic:client-letter`) handles routine client correspondence such as appointment confirmations, document requests and updates. Anthropic's Claude for Legal treats all of this as draft work for attorney review, with explicit gates before anything is filed, sent or relied on.